Between one lookup and the next, a pharmacy inventory agent has to reason about what it found: check stock, think, query a supplier, think again, then place an order. When the agent ran on Claude Sonnet 4.5, its developer sent the `interleaved-thinking-2025-05-14` beta header with each Messages API request. He is now switching to Claude Sonnet 5.6 and worries that deleting the header will make the agent chain its lookups without pausing to reason.

He can delete it. On Claude Sonnet 5.6, adaptive thinking runs between tool calls automatically, so the agent reasons between the stock check and the supplier query without opting in. The same cleanup applies to code that starts from Claude Sonnet 4 or Claude Haiku 4.5: remove `interleaved-thinking-2025-05-14` as part of the migration.